**Can Windsor.ai for Paid Media actually start new campaigns, or is it just a reporting plugin?**

It does more than report. The plugin's listing in the Claude marketplace names campaign building among the things people use it for. On Google Ads, they build Search campaigns, covering everything from the keywords to the ads and sitelinks. On Meta Ads (Facebook and Instagram), they launch campaigns aimed at sales, leads, traffic or messages. The listing adds that Claude asks you to confirm each change, and that new campaigns, ad sets and ads start paused or as drafts.